Tomasz is the only IT person at a logistics firm, and he keeps an internal wiki page for each add-on that staff use with Claude. A dispatch manager has asked for Hubstaff, so Tomasz needs to write down exactly which tools come with it.

The Claude marketplace listing for Hubstaff, at claude.com/marketplace/plugins/hubstaff, shows five tools provided by the Hubstaff MCP server:

- `call_endpoint`
- `describe_endpoint`
- `list_endpoints`
- `list_organizations`
- `record_feedback`

Three of the five have "endpoint" in their names: `call_endpoint`, `describe_endpoint` and `list_endpoints`. The other two are `list_organizations` and `record_feedback`. Tomasz copies all five names into his wiki, along with the listing's statement that the server enables AI tools to understand and work with workforce data in real time.